While building an internal dashboard for a design agency, a freelance developer needs to decide what one row of training data should stand for. The agency's employees take Claude Academy courses, and he is unsure whether a record describes a whole person, a whole course, or something narrower.

In the Claude API's organization endpoints, the unit is the Academy Enrollment. Each Academy Enrollment shows one organization member's progress in one Claude Academy course. It is therefore a pairing of a single member with a single course, so a row in his dashboard fits best as "this member, this course, this progress" rather than as a summary of everything a person has studied.

He retrieves these records with the List Academy Enrollments endpoint, which lists the Academy Enrollments of the organization's members:

```
GET /v1/organizations/academy/enrollments
```